While reading baseline failures for a Claude-based bike-repair advisor, a developer finds that the grading rubric penalizes a correct torque recommendation. He assumes that fixing the rubric means generating every answer again from scratch.

No model re-run is needed. When an eval's rubric or ground truth (the expected value for a case) turns out to be wrong, he corrects it and re-grades the baseline in place by re-running the judge on the stored transcripts. The advisor's answers are already in those transcripts; only their grades have to be produced again. This should be finished before round 1 of hill-climbing, the loop of changing the app and re-scoring it, so that later rounds are compared with a baseline graded under the corrected rubric.